In-app Workforce Identity sign-in, set up through the `inferenceVertexWorkforce*` keys, connects Claude Desktop on 3P to Google Cloud's Agent Platform (formerly Vertex AI) using a corporate identity from a third-party identity provider (IdP) such as Entra ID, Okta or Ping. Users sign in inside the app. The app runs PKCE against the IdP and then exchanges the resulting ID token at Google STS. No per-device prerequisite applies, and Cloud Audit Logs show each user as a workforce-pool principal. It suits organizations that don't want to provision Google identities.